**Claude Opus 5.5 gives me a 400 when I name a tool in `tool_choice`. What's the closest substitute?**

Claude Opus 5.5 rejects forced tool use, so keep `tool_choice` on `auto` and request the tool in the `user` message. In Python, with `client` as an `anthropic.Anthropic()` instance and `tools` as a list that defines `get_weather`:

```python
response = client.messages.create(
    model="claude-opus-5-5",
    max_tokens=1024,
    tools=tools,
    tool_choice={"type": "auto"},
    messages=[{"role": "user", "content": "What's the weather like in London? Use the get_weather tool in your response."}],
)
```

This points Claude at the tool without compelling the call. Claude might still answer directly, so look through the response content for a `tool_use` block before your code assumes that a call was made.